A reminder in a copied Cowork task is held until you send a message in that task. Such copies appear when Claude Desktop duplicates your tasks because your organization's ID changed. Reminders, which have Claude continue a conversation at a later time, are available where the organization deploys Claude Desktop with its own model provider. After an ID change, write in each copied task whose reminder you still need.